**I assumed the cookbook agent's "one tool call" follow-up was enforced by some numeric argument on `send_query`. Which parameter was it?**

That call passed no such parameter. In the Claude Cookbook's Observability Agent notebook (September 12, 2025), the limit was an ordinary English sentence inside the prompt: "You can only make one tool call." The only argument besides the prompt was `continue_conversation=True`:

```python
result2 = await send_query(
    "Are there any flaky tests in the recent failures? You can only make one tool call.",
    continue_conversation=True,
)
```

Here `send_query` is the cookbook's Python wrapper from `observability_agent.agent`. In the recorded run, the agent made exactly one call, to `mcp__github__search_issues` on the GitHub MCP (Model Context Protocol) server, to look for flaky tests.